A university technology-transfer officer used to US patents is handed a family of European and national filings and asks how often fees come due. The portfolio skill in the ip-legal plugin of Anthropic's claude-for-legal repository gives a different rhythm from the US one, where utility patent fees fall at 3.5, 7.5 and 11.5 years from grant. For EPO (European Patent Office) and national patents, annuities are typically due every year, counted from filing or from national phase entry. "Typically" matters here: the skill states that national rules vary and must be confirmed per jurisdiction. Like all the skill's rules, this reflects public requirements as of its build date, so he should check the relevant registry before paying.